Networking shows up in two places when configuring Claude Managed Agents. Questions about cloud and networking config, about reuse, or about which endpoints manage the setup lead to environments, one of the four architectural pieces along with agents, sessions and vaults. Questions about the runtime, the image, or the knobs for storage and network lead to cloud containers.